The region where a Claude Messages API request runs its inference comes from one of two places. By default, it is taken from the `default_inference_geo` of the workspace. To name the geographic region on an individual `POST /v1/messages` call, add a string field to the request body called `inference_geo`. The field is optional, so the workspace default applies to every call that leaves it unspecified.